Most class names from a gym chain's booking app work as labels on Claude projects, but a handful never go through. One contains a combined family emoji, another was copied from a cell with a line break, and a third looks perfectly ordinary.

These labels are project tag values in the Claude Admin API (beta, header `ce-project-tags-2026-10-09`), and a value can't contain control characters or invisible characters. Tabs and line breaks are control characters. Zero-width spaces are invisible characters, which explains the name that looks fine, and so are the joiners inside combined emoji, which rules out the family emoji.

Before calling Add Project Tag Value or Update Project Tags, the developer inspects each name character by character, replaces tabs and line breaks with ordinary spaces, strips zero-width spaces and drops emoji that are built with joiners. A final trim matters too, because a value can't start or end with whitespace.